**Q: What is Pi Security? I saw the name while browsing Claude plugins.**

Pi Security is a plugin listed in the Claude marketplace on claude.com, at claude.com/marketplace/plugins/pi-security. Its tagline there describes it as an "agentic product security platform," and the page has an "Add to Claude" button for connecting it. That phrase is the listing's own characterization of the product. The tools that come with the plugin give a more concrete picture of its scope: they deal with design reviews, findings, threat models, remediation plans, playbooks and a knowledge base, among other things.